**Q: Do I need separate rules for protecting the prompt cache and protecting Claude's earlier thinking blocks? It sounds like two systems to track.**

One discipline serves both. On Claude API models that run the preserved-thinking check, each thinking block is tied to the conversation that produced it. Editing `system`, `tools` or earlier messages invalidates that earlier reasoning, and those are the same edits that restart the cache. So keep `system` and `tools` fixed for the session, and treat `messages` as append-only.

Four things sit outside the check: `cache_control` markers, `effort`, `max_tokens` and `tool_choice`. Outside the check doesn't mean free, though: changing top-level `effort` between requests still starts the cache over. The set of checked models changes with releases.